For months, the developer behind a veterinary clinic's appointment assistant has kept a text file of forum snippets and half-remembered tips about switching to a newer Claude model. The file contradicts itself in places, and she no longer trusts it enough to start the upgrade.

Anthropic publishes material for exactly this job. The Claude Platform documentation has migration guides, which are guides for moving to the latest Claude models from previous Claude versions. She picks one by her destination model. There are four: one covering both Claude Fable 5.2 and Claude Mythos 5.2, one for Claude Opus 5.6, one for Claude Sonnet 5.6 and one for Claude Haiku 5.5.

If she hasn't chosen a destination yet, the Models overview offers performance comparisons. The API overview holds detailed specifications, and the Claude Platform release notes track API updates.